**Q: A client just asked me why their margins slipped. Can the Intuit Accountant Suite connector help with that sort of question, or is it only for data entry?**

It is meant for that sort of question as well as for bookkeeping entries. The Intuit Accountant Suite connector lets an accountant ask Claude what is driving a client's cash or margins, and the answer comes from that client's QuickBooks books. The connector's listing in the Claude marketplace presents this as advisory work, with the words "Get to the advisory work sooner." To look further into a margin question, you can also ask in plain language for a profit and loss report or break down the client's sales by customer or product.